The Apollo Skills plugin for Claude Code spans nine parts of Apollo's GraphQL tooling. Its listing in the Claude plugin marketplace names Apollo Client, Apollo Server, Apollo Federation, Apollo Connectors and Apollo Router. It also names the Rover CLI, which is a command-line tool, along with Apollo iOS, Apollo Kotlin and the Apollo MCP server.